An engineer at a game studio keeps a list of which code repositories and plugins each team's Claude Tag setup should have. Whenever a new game project starts, she edits those assignments by hand, and the list drifts from reality.

The Claude Tag API can take over this chore. Since December 3, 2026, it has endpoints that read and replace two things in an Access bundle: the GitHub repositories and the plugins. A script can fetch the bundle's current contents, compare them with the studio's list, and send a replacement where they differ.

These endpoints are in beta and are offered to Claude Enterprise organizations. Requests to them use this beta header:

```
experimental-claude-tag-2026-10-21
```